**AWS credential reuse in Claude Tag federated agent access**

AWS credential reuse in Claude Tag's federated agent access means that Claude keeps the credentials it gets for a role for up to an hour for the same agent. Requests from several threads can therefore show up under one CloudTrail session. Editing the role's trust policy leaves credentials that Claude already holds unaffected. A new sign-in happens when the credentials are close to expiring, or within about five minutes if AWS keeps answering Claude's requests with 403.